**We already log `agent.*` and `session.*` events from our Claude Managed Agents sessions. After adding outcomes, which new event types will turn up in those logs?**

Three of them, all prefixed `span.outcome_evaluation_`. In Claude Managed Agents (beta), an outcome is a task plus a rubric that a separate grader scores each iteration against, and the grading is reported through these events:

- `span.outcome_evaluation_start`: the grader began scoring an iteration.
- `span.outcome_evaluation_ongoing`: a heartbeat while the grader runs.
- `span.outcome_evaluation_end`: the grader finished one iteration.

They appear on the standard event stream, alongside the `agent.*` and `session.*` events you already collect, whether you read them through `sessions.events.stream` or `sessions.events.list`. If your logger only accepts those two prefixes, extend the filter so the three outcome events get through.